Getting an endpoint detection and response (EDR) sensor into the virtual machine where Claude Cowork runs code depends on a step by IT. The sensor has to come from a supported vendor, and IT has to deploy it through MDM. Until that deployment happens, nothing is installed. This condition is part of the Claude Cowork EDR sensor beta, announced November 2, 2026.